A school district reorganizes its departments each summer, and Rebecca in the district office has to rebuild the staff groupings in Zoom's directory and move teachers between them.

The Zoom Team Chat API calls these IM directory groups, and its IM Groups tag has eight operations under `https://api.zoom.us/v2`:

```
GET    /im/groups                                imGroups
POST   /im/groups                                imGroupCreate
GET    /im/groups/{groupId}                      imGroup
PATCH  /im/groups/{groupId}                      imGroupUpdate
DELETE /im/groups/{groupId}                      imGroupDelete
GET    /im/groups/{groupId}/members              imGroupMembers
POST   /im/groups/{groupId}/members              imGroupMembersCreate
DELETE /im/groups/{groupId}/members/{memberId}   imGroupMembersDelete
```

At `/im/groups`, GET lists groups and POST creates one. With a `groupId`, GET retrieves, PATCH updates and DELETE deletes that group. The members path lists members with GET and adds them with POST, and a member is deleted by `memberId`. The Zoom plugin for Claude lists these in `team-chat.md`.